Someone opening a saved Claude for Government analytics archive later can tell what it covers from a file inside it: `export_info.csv` notes the export time, organization, view, window, date range and time zone of the dates. That ZIP archive, holding one CSV per table for the current view, comes from choosing All in the Download menu, found on the Analytics page outside the Breakdown tab. Picking any other entry in that menu saves just one table.